Dev manages IT for a chain of dental offices, and a Zoom-connected reminder tool has stopped working. One log line says the app is disabled; another, from a different account, says an admin disabled the token. He wants to know whether either can be fixed in code.

The Zoom plugin, a partner-built Claude plugin for Zoom integrations, sends both cases to Zoom in its OAuth error reference.

Error 4717, "The app has been disabled", means what it says, and the guidance is to contact Zoom support to enable the app.

Error 4738, "The token is disabled by admin.", means an admin turned off pre-approval for the related app for users under an account. The guidance there is to contact Zoom for further support. Dev can note which code each account shows so that he describes the right situation to Zoom.